**Dialect-specific features noted by the data-context-extractor skill**

The SQL dialect reference of the data-context-extractor skill (data plugin, Anthropic's knowledge-work-plugins repository) records a few items under a single dialect only. For Databricks it lists the Delta features `DESCRIBE HISTORY` and time travel with `VERSION AS OF`. For PostgreSQL/Redshift it notes a native BOOLEAN type whose values are written `TRUE` and `FALSE`. For BigQuery it warns that most functions ignore NULLs in aggregations and recommends `IFNULL()` or `COALESCE()`.